ZDR (zero data retention) eligibility applies to Claude's computer use tool, with one caveat: restrictions apply to Covered Models. The tool, which gives Claude screenshot, mouse and keyboard control of a desktop, is client-side. Screenshots and files are captured in the developer's environment and stored there, and Anthropic is not the party that captures or stores them.